**Fetching a Zoom meeting, with recordings only if permitted**

An application may need a meeting's details in every case but want its recordings only when the token allows it. In the Zoom plugin for Claude's authorization-patterns reference, the meeting lookup `getMeeting` is a required step under `meeting:read`, while the recordings step is optional:

```javascript
{
  name: 'getRecordings',
  required: false, // Optional - won't fail chain
  requiredScopes: ['recording:read'],
  execute: async (token, prev) => {
    const meeting = prev.find(r => r.name === 'getMeeting').data;
    return getRecordings(meeting.uuid, token);
  }
}
```

The recordings call depends on the `uuid` found in the earlier result. Lacking `recording:read` drops this step alone and leaves the chain intact. The example array holding both steps is named `meetingWithOptionalRecording`.